# Review comments on a thread cleanup job

A pull request adds this Python job for Claude Managed Agents (beta). It aims to free places under the limit of 25 child threads per multiagent session.

```python
for thread in client.beta.sessions.threads.list(session.id):
    client.beta.sessions.threads.archive(thread.id, session_id=session.id)
```

**Status is ignored.** The archive call works only on an `idle` thread. One blocked on `requires_action` qualifies. A running thread must first get `client.beta.sessions.events.send(session.id, events=[{"type": "user.interrupt", "session_thread_id": thread.id}])`. An interrupted child skips the report it normally sends the primary agent when a turn ends, so a routine job should leave running work alone.

**Workflow run threads are included.** The server archives those itself, and archiving them is not possible while the run is open. They have a non-null `workflow_run_id`.

**The primary thread is included.** Its `parent_thread_id` is `None`, and it doesn't count toward the limit.

```python
for thread in client.beta.sessions.threads.list(session.id):
    if thread.parent_thread_id is None or thread.workflow_run_id is not None:
        continue
    if thread.status == "idle" and thread.id in finished_ids:
        archived = client.beta.sessions.threads.archive(thread.id, session_id=session.id)
        print(archived.status, archived.archived_at)
```

Here `finished_ids` is the application's own set of threads whose work is complete. Archiving is optional, so anything still needed can stay.

**Suggestion: build that set from events.** The primary stream, `/v1/sessions/{session_id}/events/stream`, reports each thread's lifecycle. `session.thread_created` supplies `session_thread_id` and `agent_name`, and `session.thread_status_running` marks the start of activity. `session.thread_status_idle` means the agent awaits input and gives a `stop_reason`, which tells a finished turn from a blocked one. `session.thread_status_terminated` marks the end.